PKCE and issuer identification each apply without exception in Claude Platform OAuth (beta), one on the way out and one on the way back. PKCE (RFC 7636) is required with `S256` on every authorization request. Authorization server issuer identification (RFC 9207) supplies the `iss` parameter, which `auth.claude.com` includes on every redirect to your app, including redirects that report an error.